Google Compute Engine is the name of a plugin on the Claude marketplace, listed at claude.com/marketplace/plugins/google-compute-engine. Its one-line description reads "MCP server for Google Compute Engine." The listing carries an "Add to Claude" link, which opens in a new tab, followed by a short statement of purpose and a list of the tools that the server provides.